`POST /v1/agents/{agent_id}/archive` is ArchiveAgent in the Claude Managed Agents beta, and it moves an agent into its terminal state. Three effects follow from the call. The agent becomes read-only. New sessions can no longer reference it. Sessions that were already using the agent continue. None of this can be reversed, because the API has no unarchive operation, so the `agent_id` deserves a second look before the request goes out.